**Q: Plan: overwrite the value in the existing Kubernetes Secret that I made for our Helm-installed MCP tunnel (Claude Enterprise). Fine for a connect token change?**

A: When you create the token's Secret yourself, use a new Secret and leave the existing one alone. This command prompts for the token and creates a Secret with a timestamp in its name:

```bash
(
  printf 'Connect token: '; read -rs TOKEN; echo
  [ -n "$TOKEN" ] && printf %s "$TOKEN" |
    kubectl -n mcp-tunnel create secret generic "tunnel-connect-$(date +%Y%m%d%H%M)" \
      --from-file=connect-token=/dev/stdin
)
```

`kubectl` prints the name of the Secret it created, which you need when you point the install at it. Substitute your install name for `mcp-tunnel` if it differs. Keeping the same Secret is the method for installs where a secrets tool writes the token.